**Q: Our security team lives in Elastic all day, and I'd rather not give them yet another console just for Claude. Can Claude activity show up there?**

It can. Elastic has an integration with the Claude Compliance API, the interface that lets security platforms monitor Claude activity. The integration collects Claude audit and usage activity so your team can detect security risks, support compliance requirements, and investigate AI-related incidents. The Compliance API is available to Claude Enterprise plans and Claude Platform customers. For Claude Enterprise, the Primary Owner enables it under Organization settings > API, you create an access key, and you follow the Elastic setup guide. Claude activity then flows into the dashboards and workflows your team uses for other applications. For Claude Platform, contact your Anthropic sales team.